**Where settings, sources and Slack IDs arrive in a Claude Tag response**

To see a Slack channel's settings, where each one comes from, its IDs, and when it was set up and last changed, read one record from the beta Claude Tag API (Claude Enterprise organizations only). That record is the channel object, marked `type` `slack_channel`, with Slack's `workspace_id` and `channel_id` under `slack`. Its counterpart, the workspace object, repeats those fields but is marked `slack_workspace` and has no `channel_id` under `slack`, just `workspace_id`.